Two developers building a Claude-powered tutoring app for high-school chemistry have just finished measuring answer quality with `/claude-api build-eval`. One wants to commit only the Python script. The other wants to commit every file the run produced.

The recommended option lies between those positions. An eval consists of inputs, a way to run the app on them, and a way to grade the outputs, so the commit should hold:

- the runner, which executes the app on each input
- the inputs
- the grader
- `.claude/hillclimb/<flow>/`, the eval's artifact directory, without its `traces/` directories

The `traces/` directories hold run transcripts, which are bulk output. The workflow offers this option as "Commit the eval (Recommended)" and quotes the real count in the form "N files, ~X MB". With that set committed, the tutoring team can rerun the eval after their next prompt rewrite.